The tunnel's page in **Organization settings > Tunnels**, at https://claude.ai/admin-settings/tunnels, shows a certificate authority (CA) once it has been added to a Claude Enterprise MCP tunnel. The same addition is recorded in the Compliance API, provided the organization has that API turned on. Neither record bypasses Anthropic's content delivery network (CDN): both pass through it on the way to the organization.